A freight-tracking company is choosing where to host an agent that chases late shipments. The agent will run on Managed Agents, and the on-call engineer has one demand: the calls that their backend makes to it must show up next to the rest of their request timelines.

That demand is met by OpenTelemetry tracing in the Anthropic SDK, which emits a span (one traced operation) for each request that the code sends. For Managed Agents, three platforms list it as available: the Claude API, Claude Platform on AWS, and Claude Models on Google Cloud (Anthropic managed). All models work on each of the three, so the shortlist depends on platform alone.

Amazon Bedrock, Amazon Bedrock (bedrock-runtime), Claude Models on Google Cloud (Google managed) and Microsoft Foundry list only the Messages API. The team picks from the first group and registers a tracer provider before the first SDK call.